For a specific, well-defined problem where execution should be predictable and reliable, a developer using the Claude API has two architectures to weigh. Giving Claude tools and letting it formulate a plan, known as an agent, is the less predictable option. Defining the series of calls to Claude ahead of time suits this kind of problem better and runs more dependably. That second architecture is the workflow.